An engineering lead at a legal software company must pick a language model and is tempted to go with whichever one has the best reputation. He asks how a patent-focused company handled the same choice.

Solve Intelligence, which built its patent product on Claude, declined to choose by reputation, according to Anthropic's case study. With legal accuracy as the bar, it ran candidate models on real patent work whose answers were already known. The grading came from people who had done that work themselves, which was possible because more than a third of the Solve Intelligence team are registered patent attorneys and professionals. A model earned its place only by getting the answers right. The process did not end with the first selection: every new model still faces the same tests.